`client.messages.create` in the Anthropic Python SDK returns summarized adaptive thinking from Claude Opus 5.6 when `thinking` is `{"type": "adaptive", "display": "summarized"}`. Loop over `response.content` and branch on each block's type: `block.thinking` holds the summary in a `"thinking"` block, and `block.text` holds the answer in a `"text"` block.

```python
import anthropic

client = anthropic.Anthropic()

response = client.messages.create(
    model="claude-opus-5-6",
    max_tokens=16000,
    thinking={"type": "adaptive", "display": "summarized"},
    messages=[{"role": "user", "content": "Plan a no-downtime move of a 2 TB orders table."}],
)

for block in response.content:
    match block.type:
        case "thinking":
            print(f"\nThinking summary: {block.thinking}")
        case "text":
            print(f"\nResponse: {block.text}")
```